The Skill 9 Meta-Framework in Anthropic's bio-research plugin ends by summarizing what its complete problem-selection workflow involves. It describes the workflow as substantial and says that each step builds on the last. The researcher moves through about 2 weeks of intensive planning. According to the framework, the results are comprehensive documentation, clear decision criteria, communication materials, and living documents, which are files kept up to date to provide ongoing guidance during the project.